An analyst reopens a quarterly forecasting script that she last ran in the spring of 2026. It sends sales notes to `claude-opus-4-1-20250805` on the Claude API, and now every request fails before any text comes back.

The script points at Claude Opus 4.1, which is no longer available there. Anthropic notified developers of its deprecation on June 5, 2026, and the retirement followed on August 5, 2026. On the Claude API, the Messages API answers a request for a retired model with a 404 `not_found_error`, so rerunning the script will not help.

The recommended replacement for Claude Opus 4.1 is `claude-opus-4-8`. She replaces `claude-opus-4-1-20250805` with that ID, then runs last quarter's notes through it to see how the new model performs on her task before using it for the current forecast.